**Only `cma-server` is running after my Compose restore**

*New to this. I restored our self-hosted Claude Managed Agents database on Docker Compose, started `cma-server`, and fixed the records from a second terminal. What starts the sandboxes?*

Restart any workers that you stopped, switch back to your first terminal, and run:

```bash
docker compose up --build -d
```

This starts the rest of the stack, sandboxes included. Stay out of the second terminal for this command: it is set up as a client of your server, and `docker compose` run there would pass your client's variables to the server.

The step is destructive. It permanently deletes the `/workspace` files of sessions created since the backup, whether or not idle cleanup is off, so copy anything that you need first.